**A gateway that strips auto mode's server-side check**

On Claude Code v2.1.345 or later, a gateway that carries requests to the API may be removing the server-side check from auto mode requests. The API then refuses them, and the message still asks for a newer version even though the gateway is the likely cause. When the version really is too old, the remedy is an update that follows the steps for that install, then a restart of Claude Code or another run of the `claude -p` command. In both cases the error reads `Auto mode needs a newer version of Claude Code`, with status 400.